Before wiring up a repair-estimate assistant for a bicycle shop, a Python developer wants the smallest script that proves Claude answers through the shop's Google Cloud project.

Claude Models on Google Cloud (Anthropic managed) has a Python client for this, `AnthropicGoogleCloud`, currently in beta. Install it with `pip install -U "anthropic[google_cloud]"`. The calling identity needs the `roles/claude.user` role and Application Default Credentials. With `ANTHROPIC_GOOGLE_CLOUD_PROJECT` and `ANTHROPIC_GOOGLE_CLOUD_WORKSPACE_ID` exported, the constructor takes no arguments:

```python
from anthropic import AnthropicGoogleCloud

client = AnthropicGoogleCloud()

message = client.messages.create(
    model="claude-opus-5-6",
    max_tokens=1024,
    messages=[{"role": "user", "content": "Hello, Claude"}],
)
print(message)
```

The model ID `claude-opus-5-6` selects Claude Opus 5.6. One check comes before running it: anyone with a zero data retention (ZDR) arrangement should confirm that the arrangement applies to Claude Opus 5.6 before calling that model.